**Q: Developer portal is flagging some of my tools. What's it looking for?**

Check their annotations. Every tool in a connector submitted to Claude's Connectors Directory must have a `title` and whichever of the `readOnlyHint` or `destructiveHint` annotations applies to it. The developer portal at claude.ai/directory/manage flags tools that are missing them.

The rule covers every tool on the MCP server, so go through the full list and not only the main ones. Give each tool a `title`, then add the applicable hint. Tool annotations are one of the fixed requirements for all connectors in the directory, alongside security, authentication, privacy and documentation. Reviewers also read tool names and descriptions, and the connector review criteria explain how they do that.